What belongs on a help screen? A freelance developer handing a multi-purpose Claude Code slash command to a client is unsure how to lay it out.

The built-in help template in the documentation-patterns reference of the plugin-dev plugin's command-development skill (Anthropic's claude-plugins-official repository) supplies a layout. Its frontmatter declares `argument-hint: [subcommand] [args]`. The help text has USAGE, SUBCOMMANDS and EXAMPLES sections, each subcommand is listed with its argument, where it takes one, and a one-line description, and a closing pointer sends users to per-subcommand detail:

```markdown
  USAGE:
    /command [subcommand] [args]

  SUBCOMMANDS:
    init [name]       Initialize new configuration
    deploy [env]      Deploy to environment
    status            Show current status
    rollback          Rollback last deployment
    help              Show this help

  EXAMPLES:
    /command init my-project
    /command deploy staging
    /command status
    /command rollback

  For detailed help on a subcommand:
    /command [subcommand] --help
```

The developer swaps in his own subcommands and keeps the structure, so the client sees syntax, choices and sample invocations together.